Web search and web fetch are two of the prebuilt tools in Claude Managed Agents (beta), and both run outside the sandbox. An environment with `limited` networking still controls them through its `allowed_hosts` list. When that list names no hosts, web fetch returns no pages and web search returns no results. A developer whose agent relies on either tool adds the hosts that the agent needs to `allowed_hosts`.